**Do `files` and `generated_files` entries share a schema?**

*Designing one table for all file entries on Compliance API chat messages. Same columns for both arrays?*

Nearly, judging by Anthropic's example Get chat messages response for Claude Enterprise chats. Entries in `files` (mainly user attachments) and in `generated_files` (files the assistant created through tool use) both show `id`, `filename`, `mime_type`, `size_bytes` and `md5`. The difference is `created_at`: the example's `files` entry has it, and its `generated_files` entries do not, so a shared table should let that column be empty. Here is the `files` entry:

```json
{
  "id": "claude_file_01UaT9wBcDfGhJkLmNpQrSv7",
  "filename": "dashboard_mockup_v1.pdf",
  "mime_type": "application/pdf",
  "size_bytes": 482133,
  "md5": "56367e4d2705cc9c025ad07424e944f0",
  "created_at": "2026-04-10T08:09:10Z"
}
```